**`@Claude !scheduled` and listing routines in Claude Tag**

`@Claude !scheduled` is the message to send from inside a Slack thread to check a channel's routines, the scheduled jobs Claude Tag runs there. It is preferred in threads because a plain-language question asked there makes Claude list that thread's routines first, and it may leave out the rest of the channel's. The plain-language form is `@Claude what routines do you have set up in this channel?` Checking is worthwhile before creating a routine, since schedules are channel state and someone else may have set them up.